Monthly or quarterly batches are the recommended rhythm for roadmap updates, with an exception for anything that is truly urgent. A second safeguard is having a threshold for change, so that each new piece of information does not trigger a revision. Anthropic's product-management plugin offers both practices in its roadmap-update skill, under the heading "Avoiding Roadmap Whiplash".